# Support ticket thread: "Nobody on my team can send a prompt"

*An illustrative internal ticket at a Claude Enterprise organization whose Inference hooks send prompts to an AI security server for allow or deny verdicts.*

**Help desk:** Several teams report that every prompt is blocked. The verdict server was down earlier.

**Owner:** The circuit breaker tripped after sustained server failures. While it's tripped, user requests don't reach our server, and our **Failure handling** choice governs every inspected request. Ours is **Block the request**, so people stay blocked until it resets.

**Help desk:** Can I list who was affected from the Activity Feed?

**Owner:** No. The feed gets no per-request Inference hooks activities during a trip. The trip activity is its record of that period.

**Help desk:** The server is healthy again. Do we wait?

**Owner:** Normally that works. From 3 minutes after the trip, Anthropic sends a background test request, at most about once per minute, without involving any user request. A valid allow or deny resets the breaker, and anything else keeps it tripped while testing continues. The feed wouldn't show it, since automatic recovery goes unrecorded in every mode.

**Help desk:** It has been much longer than that.

**Owner:** I edited a setting after the trip. Any Inference hooks change, even rotating the signing secret, ends those tests. I'll reset it by turning **Enforce verdicts** back on.

**Help desk:** Would toggling **Allow for your organization** under **Data and privacy** do the same?

**Owner:** Not quite. Switching it off stops all checks and makes the settings unavailable, though the endpoint configuration, custom headers and secret survive. Switching it on clears the trip but forces **Enforce verdicts** off, so I would still have to enable enforcement.